`ant profile activate` and `ant auth status` work as a pair when CLI sign-in is your Claude Platform credential. After signing in under a CLI profile for the workspace your Messages API requests should use, run the first command to make that profile active and the second to confirm it:

```bash
ant profile activate <profile>
ant auth status
```

A company offering Enterprise Frontier Safeguards (EFS) to customers shouldn't skip the confirmation. A request that goes through a different workspace can succeed without EFS.